**If I poll Claude's usage and cost reports a lot while investigating our bill, am I adding to that bill in tokens?**

No. Calls to the Usage and Cost Analytics API are report reads. They don't invoke a model, so they consume no tokens. What you get back is your organization's real usage and cost numbers, which is why measuring this way beats estimating from code. The hurdle is access. The credential you need depends on your organization type and on the platform you use, so confirm which one applies to you before writing the integration. Individual accounts have no credential for this API at all; in that case, estimate the token profile from your request-building code.